**Retrospective: why linking one AWS account for Bedrock ZDR took three tries**

This illustrative write-up follows a team preparing an AWS account to offer zero data retention (ZDR) to its eligible end customers on Amazon Bedrock. The engineer, Tomás, requested access with the AWS CLI. The Anthropic admin, Leila, handled the Verification Portal.

**What was sent.** The CLI response held an `applicationToken`, the value that ties the AWS request to the portal. (In the console, **Generate token** on the **Zero Data Retention for Platforms** card produces it, and you paste it into the portal.) Tomás sent this link as a secret:

```text
https://portal.anthropic.com/partner-login/aws#applicationToken=<application token>
```

**First try.** Leila opened the link after ninety minutes. It works for an hour. Tomás started a new session, since the request needs at least an hour left on a role that allows longer sessions, and asked again.

**Second try.** Tomás had sent only the link. The message should also carry the AWS account ID, the organization to sign in to, and the linking instructions. Leila signed in to the wrong organization and learned that the account was linked to another one. The 10 minutes allowed after the portal opens ran out meanwhile, which by itself means requesting access again.

The other organization was the one on the Claude API holding the team's user profiles, so it was the correct choice, and the fix was a new request and a sign-in there. Had it not held the profiles, the team would have contacted its Anthropic account team, because a company can't unlink an AWS account itself.

**Third try.** Leila signed in although her browser had a session, linked the account again despite the existing link, and chose **Customer use** when asked. The company had already accepted the **Platform Zero Data Retention terms**, so linking was enough. Terms that are needed but not shown go to the account team.